**Troubleshooting: cloud threads in a Claude project keep stopping with "blocked"**

*Applies to:* Projects (public beta on Pro, Max, Ultra, Team, and Enterprise plans), for threads that run as Claude Code cloud sessions. A project is one conversation where Claude starts a thread for each task you hand it.

*Symptom:* Several threads report "blocked" or work around access that they lack. The cause is usually one shared gap in the project's setup, not a separate problem in each task.

*Diagnose:* In the project conversation, ask Claude: "For every open thread, list what you asked it to do, what it assumed or couldn't reach, and what it's waiting on." Some gaps belong in the project instructions. The three below belong in the cloud environment, the configuration that cloud threads run with.

| What the threads report | What to change in the cloud environment |
| :- | :- |
| A host on the network was unreachable | The network access, since the environment controls what cloud threads can reach |
| A configuration value or secret was missing | Add it as an environment variable or a network secret |
| A tool wasn't installed | Add a setup script that installs it |

*Verify:* Fix the gap once, then send a single thread. After it succeeds, send the rest of the work again as new threads.

*If you then see "Setup script failed":* Correct the script in the environment and ask Claude in the project conversation to run the task in a new thread, so that the script runs again.

*If you see "The project's environment was removed":* Choose a different one in **Project settings > Environment**. That change applies to new threads.